Suppose a Zoom app has to delete a chat file, act on a channel's messages, add or delete custom emojis, and run shared spaces: creating or deleting them, changing settings, adding or removing members, promoting and demoting administrators, handing over ownership, and moving channels. The classic scopes reference in the Zoom plugin of Anthropic's knowledge-work-plugins repository puts all of this under one classic OAuth scope. Its label is "Manage Chat Message Info" and its name is `chat:write`.